**Check still held after fixing the code**

Pushing a fix does not always release the **Claude Approvals** check on a GitHub pull request, because a Code Review that failed on an earlier commit can continue to hold it. Watch for a new review to begin. If none does, someone with write access should add a new pull request comment that contains only this text:

```
@claude review
```